Two questions come up when existing agents join a Claude Managed Agents (beta) multiagent setup: which ones may the agent hand tasks to directly, and which ones may a background workflow run put to work? Each answer has its own list in the `multiagent_20261001` block. Direct delegates, known as the roster, go in `subagents.predefined_agents`. Agents offered to a run go in `workflows.predefined_agents`. The limit is 20 entries per list, and an entry is written the same way in either. On Amazon Bedrock the `multiagent` field takes only the older `coordinator` type, which cannot start runs.